**Q: A coworker said Claude Code has some slash command for migrating prompts to a new model. What is it, and what do I type for Opus 5.6?**

Your coworker means `/claude-api`. Run it in Claude Code with the target model and the address of the prompting guide for Claude Opus 5.6:

```text
/claude-api update my prompts for claude-opus-5-6 using https://platform.claude.com/docs/en/build-with-claude/prompt-engineering/prompting-claude-opus-5-6. Only fix behavior that I confirm.
```

The final sentence asks Claude Code to limit its edits to behaviors you confirm. That matches the recommended way to move to Claude Opus 5.6, which is to keep your Claude Opus 5.5 prompts and change them only where you see a problem. The prompts being updated here belong to your application that calls the Claude API; Claude Code builds its own prompts.